# Decision guide: `date` or `starting_date` for plugin analytics

The Claude API endpoint `GET /v1/organizations/analytics/plugins` has two ways to select time, and a request uses one of them, never both.

**Choose `date` when the question is about a single day.** The value is a UTC day in YYYY-MM-DD form, 2026-01-01 or later.

**Choose `starting_date` when the question is about a period.** Supplying it switches on range-rollup mode, as on the `/skills` endpoint: the response holds one row per entity, aggregated over the entire range. The start day is included, is written as a UTC YYYY-MM-DD date, and cannot be earlier than 2026-01-01.

**Add `ending_date` to close the range.** It is valid only together with `starting_date`, and the day it names is excluded. It can be no later than today and no more than 366 days after `starting_date`. If it is omitted, the range ends at today. That default is resolved once, when the first page is served, and reused for the remaining pages.

All of February 2026 is requested like this:

```http
GET /v1/organizations/analytics/plugins?starting_date=2026-02-01&ending_date=2026-03-01
```

Rollup mode matters most for distinct counts. Addable counters are summed across the days, but a distinct count is never summed where that could count the same thing twice. What a field reports over a range depends on the field, and each field's description says which case applies:

- recomputed exactly over the window;
- approximate, with typical error under 2%;
- null;
- an exact per-day sum, for creation-event counts whose daily values cannot overlap.